**Q: When Claude answers sub-questions in LlamaIndex's SubQuestionQueryEngine, is it going from memory or from my PDFs?**

In the Claude Cookbook notebook "SubQuestionQueryEngine" (March 1, 2024), the sub-answers rest on context retrieved from the documents. The Python notebook is configured with Claude Opus 5.5 (`claude-opus-5-5`) and indexes the first 100 pages of Uber's and Lyft's 2021 10-K SEC filings. The engine splits "Compare the investments made by Uber and Lyft" into sub-questions, each routed to one company's filing.

The logged answers say where they come from, opening with phrases like "Based on the context provided". One reported that Uber invested approximately $5.0 billion in 2021. Another reported that Lyft purchased $3.8 billion of marketable securities and put $0.5 billion into term deposits that year.